Rillet, according to its Claude Marketplace listing, is the agentic ERP built for Continuous Close. The listing sets it apart from traditional ERPs, which it characterizes as designed solely for humans. Rillet is described instead as built from the ground up for two kinds of worker, humans and AI agents, to work together.